A support engineer at a consultancy receives a ticket that mentions two unfamiliar tool names, `get_rai_results` and `get_at_server_auth`. The sender does not say which Claude add-on they come from, and he wants to identify it and see what related tools exist.

Both belong to the MSCI Connector, listed in the Claude marketplace at claude.com/marketplace/plugins/msci. They come from the last two groups in its list of 24 tools. Four tools carry the label `rai`:

```
get_rai_catalog
get_rai_metadata
get_rai_results
get_rai_reference_docs
```

Three tools carry the label `at`:

```
read_at_instruction_guidance
get_at_server_info
get_at_server_auth
```

Six of these seven names start with `get`. The exception is `read_at_instruction_guidance`, the only tool in the MSCI Connector whose name starts with `read`. He tags the ticket as an MSCI Connector question and pastes both groups into his notes.